**Q: Exact JSON for adding the Map example MCP App to Claude Desktop?**

Put this in `claude_desktop_config.json`, which you reach from **Settings > Developer** by clicking **Edit Config**:

```json
{
  "mcpServers": {
    "map": {
      "command": "npx",
      "args": ["-y", "@modelcontextprotocol/server-map", "--stdio"]
    }
  }
}
```

Save it and restart Claude Desktop to connect. Other examples use the same shape with a different key and package:

- `customer-segmentation`: `@modelcontextprotocol/server-customer-segmentation`
- `shadertoy`: `@modelcontextprotocol/server-shadertoy`
- `sheet-music`: `@modelcontextprotocol/server-sheet-music`

Each entry runs its server with `npx`, which fetches the latest published version every time. Pin a version, as in `@modelcontextprotocol/server-map@2.0.1`, if you're keeping the entry beyond a trial.